**Q: I found a handy plugin catalog and tried adding it in Claude Code on my work laptop. It said "is blocked by enterprise policy". Did I mistype the URL?**

That message comes from your organization's policy. When an administrator sets the `strictKnownMarketplaces` allowlist in Claude Code managed settings, adding any marketplace source outside the list fails. For example:

```
/plugin marketplace add https://example.com/other-marketplace.git
```

On such a machine, this command returns a message containing `is blocked by enterprise policy`, followed by the allowed sources. Compare your source with that list closely, since most entries match exactly: a trailing slash or a `.git` suffix counts as a different value. If the catalog isn't covered, your administrator would need to add an entry that matches it.